While drafting a termination memo for one client, a lawyer remembers a similar case she handled for a different company and wonders whether Claude will consult that other file. Under the matter-workspace skill in the employment-legal plugin of Anthropic's claude-for-legal repository, that depends on one setting. The skill tells Claude never to read across matters unless `Cross-matter context` is set to `on` in the practice-level CLAUDE.md, the configuration file at `~/.claude/plugins/config/claude-for-legal/employment-legal/CLAUDE.md`. A matter here is one client engagement with its own workspace folder. The rule follows from the skill's purpose, which is that context from one client engagement must not leak into another. If she wants Claude to be able to read across her matters, `Cross-matter context` has to be `on` in that file; without that value, the other company's matter is not to be read.